A payables team lead at a construction firm is preparing for a controls review and asks what matters most for supplier invoices and for the expenses accrued at month end. The audit-support skill in Anthropic's finance plugin answers with its table of key assertions, the qualities of each account type that a SOX 404 assessment identifies during scoping. For accounts payable, the key assertions are completeness, accuracy and existence. For accrued liabilities, they are completeness, valuation and accuracy. Completeness is listed first for both accounts, and accuracy also appears in both. The difference is the remaining item: existence for accounts payable and valuation for accrued liabilities. The team lead can match each documented control to one of these assertions. The skill does not provide audit or legal advice.